Claude Tag gained two admin features that the Claude Code 2.1.323 changelog announced. The Network events tab of Claude Tag's Activity page received a Scope filter, which lets admins download one scope's events instead of the whole organization's. Turning off Claude Tag for the organization received a confirmation step, in which the admin sees a dialog that says what stops.